# Design note: where the Claude for Outlook delete restriction is defined

**Goal.** Prevent the Claude for Outlook add-in from deleting mail. Deletion is enabled until an administrator disables it.

**Behavior.** With the restriction active, the add-in rejects moves of emails, drafts, or folders into Deleted Items, Junk Email, or any folder within them. It also rejects deletion of emails or drafts through the Microsoft 365 connector inside the add-in. No permission mode lifts this, and a user's approval cannot override it.

**Mechanism.** The restriction is one entry, `mail.delete`, in a list called `disabled_features`. In the add-in's XML manifest, the list is a parameter on every URL that begins with `https://pivot.claude.ai/?`:

| Existing URL | Edit |
| - | - |
| No list yet | Add `&amp;disabled_features=mail.delete` at the end |
| Contains `#` | Put the parameter before the `#` |
| Has a list | Extend it, as in `disabled_features=thumbs,mail.delete` |

**Replacement rules.** Other lists replace the manifest's instead of adding to it.

* A list from a bootstrap endpoint or from your own Entra claims must name `mail.delete` too.
* The Enterprise Admin Console's list takes over as soon as any feature is turned off there. `mail.delete` cannot be set in the console, so members who sign in to the organization can then have Claude delete mail.

**Out of scope.** The restriction does not govern the Microsoft 365 connector used elsewhere, other connectors' delete tools, or retention policies.